**Reviewing a colleague's script for our MCP tunnel in Claude Enterprise, where we supply our own server certificate. It fingerprints whichever `ca.crt` is most recent. Seems reasonable, right?**

That assumption can give the wrong answer. The fingerprint must come from the certificate authority (CA) that signed the `tls.crt` deployed on that install, and that might not be your newest CA. Have the script select the signing CA's `ca.crt` for each install, then run this from its directory (release 3.0.0 or later):

```bash
openssl x509 -in ca.crt -noout -fingerprint -sha256 | cut -d= -f2 | tr -d : | tr A-F a-f
```

With the wrong file, an older CA can look unused while an install depends on it. If an Owner revokes it, that install's requests fail immediately until an Owner adds it again or you replace it.